**The tools of Breezy HR MCP, compared by group**

Breezy HR MCP, the Claude marketplace plugin for Breezy, lists 24 tools, the named operations that the integration offers. Their names sort into four groups.

| Group | Name pattern | Count |
|---|---|---|
| Adding records | `add_` | 5 |
| Webhooks | `create_`, `delete_` | 2 |
| Retrieving candidate data | `get_candidate` and its variants | 11 |
| Retrieving company, pipeline and position data | other `get_` names | 6 |

**Adding records.** Four of the five tools concern candidates: `add_candidate`, `add_candidate_by_resume`, `add_candidate_document` and `add_candidate_scorecard`. The fifth, `add_position`, concerns positions.

**Webhooks.** The smallest group is a matched pair, `create_webhook_endpoint` and `delete_webhook_endpoint`. These are the only listed names that begin with `create_` or `delete_`.

**Candidate retrieval.** The largest group starts with `get_candidate` and continues with ten more specific tools:

- `get_candidate_assessments`
- `get_candidate_background_checks`
- `get_candidate_conversation`
- `get_candidate_custom_attributes`
- `get_candidate_custom_fields`
- `get_candidate_documents`
- `get_candidate_meta`
- `get_candidate_questionnaires`
- `get_candidate_resume`
- `get_candidate_stream`

**Company, pipeline and position retrieval.** Three tools address the company (`get_company`, `get_company_questionnaire`, `get_company_template`), one addresses the pipeline (`get_pipeline`), and two address positions (`get_position`, `get_position_custom_attributes`).

Taken together, the two retrieval groups hold 17 of the 24 listed tools, and 15 of the 24 names contain the word "candidate." Custom attributes appear twice in the list, once for candidates and once for positions.